**Extended thinking on older Claude models**

*New to this, and my project uses a Claude model from before Opus 4.6 and Sonnet 4.6. How do I switch on extended thinking there, and what numbers are allowed?*

On those older models, set the thinking type to `enabled` and supply a token budget in `budget_tokens`. The budget has two limits: it must be 1024 or more, and it must be strictly smaller than the request's `max_tokens`. These fields of a Messages API body satisfy both:

```json
"max_tokens": 16000,
"thinking": {"type": "enabled", "budget_tokens": 4096}
```

A budget of 500 is too small, and a budget of 16000 alongside `max_tokens` of 16000 is too large. When you later move to Opus 4.6 or later, or Sonnet 4.6 or later, use adaptive thinking, `{"type": "adaptive"}`, instead.